"Keep the reasoning from my last three hard questions" is what a beekeeping advice app's developer had in mind. In real chats, beekeepers slip in a quick "thanks", Claude's short acknowledgment may carry no reasoning, and fewer detailed analyses survive than planned.

The app uses thinking block clearing on the Claude API, a context editing strategy in beta, from Python:

```python
response = client.beta.messages.create(
    model="claude-opus-5-6",
    max_tokens=16000,
    messages=history,
    betas=["context-management-2025-06-27"],
    context_management={
        "edits": [
            {
                "type": "clear_thinking_20251015",
                "keep": {"type": "thinking_turns", "value": 3},
            }
        ]
    },
)
```

Here `history` is the app's message list. The number counts assistant turns, and two kinds are easy to overlook. The turn in progress is one of the 3, and a turn without `thinking` blocks also uses a slot. A value of 3 therefore covers the current turn and the two before it, whatever they contain. Reaching further back calls for a larger value or `"keep": "all"`.